# Code review: a restrictive Claude Desktop MDM key list

A colleague proposed these Claude Desktop managed configuration keys for plist or registry deployment:

| Proposed key | Proposed type |
| - | - |
| `isDxtEnabled` | boolean |
| `isDxtSignatureRequired` | boolean |
| `requireCoworkFullVmSandbox` | not given |
| `coworkEgressAllowedHosts` | string |
| `disableDeepLinkRegistration` | boolean |
| `disableDeploymentModeChooser` | boolean |

**Rows 1 and 2 use former names.** The baseline configuration listed under v1.3036.0 (2026-04-16) gave them as `isDesktopExtensionEnabled`, which allows desktop extensions, and `isDesktopExtensionSignatureRequired`, which requires signed extensions. Both were booleans. Please rename them.

**Row 3 is deprecated.** `requireCoworkFullVmSandbox` (require full VM sandbox) was marked deprecated under v1.3036.0.

**Row 4 has the wrong type.** The allowed egress hosts key `coworkEgressAllowedHosts` was listed as an array of strings.

**Rows 5 and 6 are correct.** `disableDeepLinkRegistration` disables claude:// deep-link handling and first shipped in v1.6889.0 (2026-05-08). `disableDeploymentModeChooser` disables Claude.ai sign-in, which its name does not make obvious, and first shipped in v1.3834.0 (2026-04-21).

**Baseline keys worth considering.** The boolean `isLocalDevMcpEnabled` allows user-added MCP (Model Context Protocol) servers, and the boolean `isClaudeCodeForDesktopEnabled` allows the Claude Code tab. Three arrays are also absent: `managedMcpServers` for managed MCP servers, `disabledBuiltinTools` for disabled built-in tools and `allowedWorkspaceFolders` for allowed workspace folders. One later change affects `isLocalDevMcpEnabled`. Release v20.24353.0 (2027-01-05) made local MCP servers of plugins required or installed for all users start in Code sessions under `false`, unless `allowedPluginMcpServers` is set.